Tomás is a freelance translator with an individual Claude Pro subscription. He wants Claude to sort a messy project folder and draft a cover document during a long train ride through tunnels. He has two doubts: whether this kind of delegated work is reserved for big companies, and whether it will run offline.

The product he needs is Claude Cowork, which carries out multi-step tasks on a user's behalf. His plan qualifies, because Cowork is available on all paid Claude plans: Pro, Max, Ultra, Team, and Enterprise. The train is the obstacle. Cowork requires an active internet connection throughout the session, not only when the task begins. Tomás should run the job somewhere his connection will hold until the work ends. Since the folder is on his laptop, he also needs the Claude Desktop app.